Keeping a person in control of what actually changes in an agent's instructions is the job of the last step in a feedback cycle used at Warp, the AI-powered terminal and agentic development environment. An improver agent proposes an edit to the issue triage agent's skill file as a PR, and review, approval and merging are done by a human. Once that has happened, the triage skill carries the new knowledge on its next run. Warp's self-improving agent loop is closed by this human sign-off.